**Q: I'm new to the Claude Platform's admin endpoints. My manager wants to see overall activity for the past month, and also what each person did yesterday. Is that one call or two?**

Two calls, both under the analytics paths of the Claude Platform Organization API:

```
GET /v1/organizations/analytics/summaries
GET /v1/organizations/analytics/users
```

The first, Get Activity Summaries, returns organization-wide activity summaries for a date range, so it suits the monthly overview. The second, List User Activity, returns per-user activity for a given day, which fits the question about yesterday. List User Activity uses cursor-based pagination, meaning the results arrive in pages and a cursor marks your position among them.